# Synced plugins in Claude Code

A plugin that you enable for your claude.ai account can follow you into the terminal. In a terminal session where you sign in with that account, Claude Code downloads the account's plugins into `~/.claude/plugins/synced/` and loads each one under the name `<name>@synced`. These are called synced plugins. The Boolean setting `syncClaudeAiPlugins`, which requires Claude Code v2.1.273 or later, controls the download. It is unset by default, so syncing happens, and writing `true` is the same as leaving the key out.

The value `false` is the one that changes behavior:

```json
{
  "syncClaudeAiPlugins": false
}
```

With it, Claude Code stops downloading synced plugins and stops loading the copies already in `~/.claude/plugins/synced/`. Whether those copies also move depends on the file that holds the key. In user settings (`~/.claude/settings.json`) or in the managed settings that an organization deploys, Claude Code moves them to `~/.claude/plugins/.trash/`. The key's full scope is user, local (`.claude/settings.local.json`) and managed settings, plus files passed with the `--settings` flag. The shared project file `.claude/settings.json` is outside that scope.

Because `false` affects every synced plugin, a narrower control exists for a single unwanted one. Set its `@synced` name to `false` in the `enabledPlugins` setting. For a plugin named `formatter`, the entry looks like this:

```json
{
  "enabledPlugins": {
    "formatter@synced": false
  }
}
```

This per-plugin route is for a synced plugin that your organization doesn't require.